# Design note: entries in our Claude Code plugin marketplace

Our repository is a marketplace, a catalog from which Claude Code installs plugins. These are the conventions for its entries and the reasons for them.

**Components are declared without conflict.** Every plugin here has its own `plugin.json`. If an entry sets `strict: false` and also declares any of `commands`, `agents`, `skills`, `hooks`, `outputStyles`, or `themes`, the plugin won't load and Claude Code reports `Plugin <name> has conflicting manifests: both plugin.json and marketplace entry specify components.` Two fixes exist: take those fields out of the entry, or set `strict: true` there, which makes Claude Code append them to `plugin.json`. An entry with no component fields looks like this:

```json
{ "name": "my-plugin", "source": { "source": "github", "repo": "owner/repo" } }
```

**Names describe function.** A plugin whose `name` is reserved draws `Plugin name "<name>" is reserved: it passes as one of Anthropic's own` from `claude plugin validate`, so we name each plugin for its job.

**Paths must mean the same file on every operating system.** When the validator says `differ only by letter case or Unicode form` or `Windows can open this path as another file`, the path may open a different file depending on the system. We change the name or path as the message directs.

**Validation runs at the root.** For a marketplace directory the validator reads `.claude-plugin/marketplace.json`, and for a plugin directory `.claude-plugin/plugin.json`. A directory with both gets both checked from Claude Code v2.1.289; earlier versions treated it as a marketplace alone. Problems in an entry's own manifest carry the entry index, as in `plugins[1] plugin.json → json: ...`.